Praxis AI's professor digital twins, virtual teaching assistants built with Claude in Amazon Bedrock, drew regular interaction from 75% of students, according to Anthropic's case study on the company. The case study sets that rate against generic AI tools or chatbots, for which it gives a student engagement figure of 14%. Praxis offers the twins to students in higher education.